The maintainer of an open-source library has years of merged changes, some of which brought in bugs that contributors repaired later. He wants to turn that history into a test of automated review, using the code as it looked when each change went in.

Claude Code's `/eval-builder` command, announced in beta on December 14, 2026, works this way. First, it helps build a test set from old pull requests that introduced bugs that were later fixed. Next, it runs `/code-review` on each pull request as it was at merge time. Finally, it reports which bugs `/code-review` would have caught.

Because every pull request in the test set introduced a known bug, the maintainer can see which of those bugs the review catches and which it misses. He begins by running `/eval-builder` at the repository root, on an eligible Claude subscription.